**Q: I set up riv2025-long-horizon-coding-agent-demo on my own repo and the GitHub workflows don't work, with no error that I can find. Where should I look?**

Check the issue labels. According to the CLAUDE.md of Anthropic's archived riv2025-long-horizon-coding-agent-demo, the workflows fail silently if the labels `agent-building`, `agent-complete` or `tests-failed` don't exist. Create them with the GitHub CLI, replacing `OWNER/REPO` with your repository:

```bash
gh api repos/OWNER/REPO/labels -f name="agent-building" -f color="FBCA04"
gh api repos/OWNER/REPO/labels -f name="agent-complete" -f color="0E8A16"
gh api repos/OWNER/REPO/labels -f name="tests-failed" -f color="D93F0B"
```

A single missing label among the three is enough to cause the problem. The repository was built for AWS re:Invent 2025 and is no longer maintained.